A product manager at a logistics software company keeps turning in product requirements documents (PRDs) that read like a filled-in form, with no usage figures and no customer voices. She wants to know how a draft could start from evidence.

Anthropic's guide "How teams at Anthropic use Claude Cowork" describes how its own product managers do this. They stack several Claude Cowork plugins in one session: productivity for personal context and calendar, data for live analytics, sales for customer insights from calls and tickets, and product for PRD structure and roadmap methodology. According to the guide, PRDs then get written from real data and customer context rather than generic templates. Claude does three things: it pulls the usage numbers, surfaces the relevant customer feedback, and drafts against the team's PRD structure.